`linear_route_sig` is a signature that the Linear × Claude Managed Agents bridge quickstart (anthropics/claude-quickstarts, `managed-agents/linear`) writes into session metadata at kickoff. `src/agent.ts` computes it as an HMAC, a keyed hash, over the Claude session ID, the Linear session ID and the organization ID. The key is a secret derived from `LINEAR_CLIENT_SECRET`, which never leaves the bridge. When a session goes idle, `src/managed-agents-webhook.ts` recomputes the HMAC and compares the two values in constant time before it posts anything to Linear.